**Q: TypeScript Agent SDK says `Claude Code executable not found at <path>. Is options.pathToClaudeCodeExecutable set?` but I can see the file sitting right there. What gives?**

That message has two possible causes, and a missing file is only one of them. In the TypeScript Claude Agent SDK, it also appears when the process can't access the file at the resolved path. The sibling message `Claude Code native binary not found at <path>` means the same thing: the file is either missing or inaccessible to the process.

Check both conditions. Confirm that the file exists at exactly the path shown in the error, and then confirm that the process running your application is able to access it.